**I set up the Microsoft 365 connector expecting Claude to appear in Word and Outlook, but it doesn't. Did I misunderstand what it's for?**

Yes, two different products are involved. The Microsoft 365 connector brings your Microsoft 365 data, such as Outlook mail and OneDrive files, into a Claude chat. It does not put Claude in the Office apps. Use the connector when you want Claude to read your mail or files while you talk to it in chat. To work with Claude inside Word, Excel, PowerPoint, or Outlook, you need Claude for M365, which handles drafting decks, docs, and email in those apps. The deciding question is where you want to work: the connector serves chat, and Claude for M365 serves the Office apps.